The `k12-lesson-differentiation` skill from Anthropic asks Claude for classroom handouts that are "warm, visual, generous, and instantly clear about what to do first." It calls for big, friendly type for young readers, a home-language gloss beside key words when the teacher named a language, a place of honor for the rule or big idea, and open room to write. Color, illustration, picture cues and emoji are welcome. The skill explains that the "never emoji" rule of the Design type, from which the page canvas is created, is about icons in polished design work.